**`comment-pr`, `upload-results` and `exclude-directories`**

`comment-pr`, `upload-results` and `exclude-directories` are three optional inputs of the claude-code-security-review GitHub Action. `comment-pr` controls whether the action comments on PRs with findings, and `upload-results` controls whether results are uploaded as artifacts; both default to `true`. `exclude-directories` takes a comma-separated list of directories to exclude from scanning and has no default.

```yaml
      - uses: anthropics/claude-code-security-review@main
        with:
          claude-api-key: ${{ secrets.CLAUDE_API_KEY }}
          comment-pr: true
          upload-results: true
```